File frames, the requests that Inference hooks send to an AI security server when file checks are on, don't use the verdict timeout that applies to prompts and tool calls. Their limit is a separate setting named **File verdict timeout (ms)**, which accepts 1 to 10,000ms and defaults to 10,000ms. Transmission of the frame is part of that budget, so a large frame crossing a slow link can run out of time. Inference hooks are offered only to Claude Enterprise organizations.